**Pydantic `BaseModel` classes as output schemas in the Python MCP SDK**

A Pydantic `BaseModel` class can serve as a tool's output schema in the Python SDK for the Model Context Protocol (MCP), version 2.4.0 or higher. In the MCP weather server tutorial, the SDK turns `Alerts` and `Forecast` into the output schemas of the `get_alerts` and `get_forecast` tools. An output schema tells clients what shape of data to expect, and each `description` passed to `Field` explains one field to whoever reads the schema.

```python
class Alerts(BaseModel):
    """Active weather alerts for a US state."""

    alerts: list[Alert] = Field(description="Active alerts, empty if there are none")
```